# Troubleshooting: a Claude custom connector did something you didn't intend

**Applies to:** custom connectors in the Claude apps, meaning remote Model Context Protocol (MCP) servers that were added by URL.

**Symptom:** After a conversation, you find that data in a connected application changed in a way you didn't plan, or a tool approval request describes an action you don't recognize.

**Background:** The tools of a remote MCP server aren't limited to reading. Through them Claude can read application data, create, modify, or delete data, and act on your behalf. For that reason, monitoring Claude's actions for unintended effects is one of the standing precautions while a connector is in use.

**What to do:**

1. **Read approval requests closely.** Review each tool approval request carefully before you respond to it.
2. **Reserve Always allow.** Click **Always allow** only when the server is one that you trust.
3. **Block any tool you don't need.** Go to your connectors at https://claude.ai/customize/connectors/yours, select the connector, and set that tool's permission to **Blocked**. This setting works on individual tools.
4. **Remove the connector if you no longer want it.** On Free, Pro, Max, and Ultra plans, you remove it from your own connectors list. On Team and Enterprise plans, an Owner removes it in **Organization settings > Connectors**, which removes it for everyone in the organization. On Enterprise, a member whose custom role includes managing the organization's libraries can do so too.

**If the server is malicious:** Report it to Anthropic's Bug Bounty Program at https://www.anthropic.com/responsible-disclosure-policy.